**Pairing AI newcomers with experienced colleagues**

Staff who are new to AI can learn from coworkers who already use it well. Regular check-ins, problem-solving sessions, and shadowing in real workflows are three ways to connect the experienced user with the beginner. Anthropic proposes this peer learning and mentorship model as an option to consider in the "Scale impact" step of its Enterprise AI Transformation Guide for Life Sciences.